A data engineer at a logistics company spends most days writing Spark jobs inside Oracle AI Data Platform Workbench and uses Claude Code as a coding assistant. Each new job starts with the same chore, which is working out how to get Spark talking to another database or storage service, and she wonders whether someone has already packaged that knowledge for Claude Code. The Claude plugin marketplace on claude.com has a listing that fits: Oracle AI Data Platform Workbench Spark Connectors. It is a plugin for Claude Code, and it supplies connector skills, each one concerned with connecting Spark on the workbench to a kind of data source. Its listing says the skills cover "every data source workbench customers commonly need." The marketplace page for the plugin includes an install option and a link to view the plugin's source.